The off-by-default procedure in Claude Tag, used to limit Claude to approved Slack channels, reaches further than unused channels. It turns Claude off in channels that are in use, so each approved channel should have Claude turned on beforehand. It also turns Claude off in group direct messages. An approved channel that is shared across a Slack Enterprise Grid might lose Claude too. The procedure relies partly on the Claude Tag API, which is in beta for Claude Enterprise organizations only.